An audit of settings at a patent-search service turns up two similar-looking permissions on its app in the Claude Console. One is deprecated, and the engineer figures he can delete it, see whether anything breaks, and put it back if needed.

That experiment isn't available. The app uses Linked billing, a beta on the Claude API that lets customers pay for Claude usage through their own Claude organization. The scope that lets an app bill its customers is `billing:attribution`, shown under **Billing** on the OAuth app's **Permissions** tab. The tab may also list the deprecated scope `org:billing_attribution`, and removing it can't be undone.

The engineer should treat removal as a permanent decision, leaving `org:billing_attribution` on the tab until he has worked through the procedure for apps that still use the deprecated scope.